**Reference: single-model system cards for Claude Opus, Sonnet and Haiku, versions 4.1 to 5.5**

Each model below has a system card, Anthropic's detailed documentation of a Claude model, that is devoted to that model only. The entries are grouped by model family.

*Claude Opus*

| Model | System card |
|---|---|
| Claude Opus 5.5 | https://www.anthropic.com/claude-opus-5-5-system-card |
| Claude Opus 5 | https://www.anthropic.com/claude-opus-5-system-card |
| Claude Opus 4.8 | https://www.anthropic.com/claude-opus-4-8-system-card |
| Claude Opus 4.7 | https://www.anthropic.com/claude-opus-4-7-system-card |
| Claude Opus 4.6 | https://www.anthropic.com/claude-opus-4-6-system-card |
| Claude Opus 4.5 | https://www.anthropic.com/claude-opus-4-5-system-card |
| Claude Opus 4.1 | https://www.anthropic.com/claude-opus-4-1-system-card |

*Claude Sonnet*

| Model | System card |
|---|---|
| Claude Sonnet 5.5 | https://www.anthropic.com/document/claude-sonnet-5-5-system-card |
| Claude Sonnet 5 | https://www.anthropic.com/claude-sonnet-5-system-card |
| Claude Sonnet 4.6 | https://www.anthropic.com/claude-sonnet-4-6-system-card |
| Claude Sonnet 4.5 | https://www.anthropic.com/claude-sonnet-4-5-system-card |

*Claude Haiku*

| Model | System card |
|---|---|
| Claude Haiku 5.5 | https://www.anthropic.com/document/claude-haiku-5-5-system-card |
| Claude Haiku 4.5 | https://www.anthropic.com/claude-haiku-4-5-system-card |

Reading across the families shows that a shared version number does not mean a shared document. Version 5.5 has three separate cards, one each for Haiku, Sonnet and Opus, and version 4.5 has three as well. Version 5 has one card for Opus and a different one for Sonnet, and the same split holds at version 4.6. A developer who runs both Claude Opus 4.6 and Claude Sonnet 4.6 therefore needs two documents. Of the thirteen links, only those for Claude Sonnet 5.5 and Claude Haiku 5.5 contain the `/document/` path segment.